**Listing only the files a Skills pipeline downloaded successfully**

When a reporting run finishes, a numbered list of file names and sizes shows what it produced. The Claude Cookbook's financial Skills notebook of October 15, 2025 builds that list in Python and skips any entry whose `success` value is false. For the remaining entries it strips the directory from `output_path` and divides `size` by 1024 to report kilobytes with one decimal place. The entries come from concatenating the Excel, PowerPoint and PDF steps' download results into one list called `all_results`.

```python
import os

print("Generated Files:")
all_results = excel_results + ppt_results + pdf_results
for i, result in enumerate(all_results, 1):
    if result["success"]:
        name = os.path.basename(result['output_path'])
        print(f"{i}. {name} ({result['size'] / 1024:.1f} KB)")
```